The clinic handbook is one of the seed documents that the `cold-start-interview` skill in Anthropic's legal-clinic plugin (anthropics/claude-for-legal) requests from a supervising professor. It means whatever procedures document the clinic gives students on day one. The skill instructs Claude to draw four kinds of content from it: clinic procedures, case management conventions, student expectations and ethical reminders. That content is what `/ramp`, the plugin's student onboarding command, will teach, so that students "get a guided walkthrough instead of a PDF they skim."